During live antique auctions, bidders put questions to an agent built on Claude Managed Agents. The developer is thinking about changing the agent's speed option before the next sale and wants to know whether the bill changes with it.

It does. When an agent's `model.speed` is set to `"fast"`, fast mode premium pricing applies. A forecast built on the model's standard token rates stops being valid for that agent, and the developer needs the fast mode rates in their place.

Fast mode is one of several pricing rules that reach Managed Agents sessions. Prompt caching multipliers, the $10 USD per 1,000 web searches charge, and the 1.1x multiplier for `model.inference_geo` set to `"us"` also apply. Checking `model.speed` on each agent tells the developer which ones are billed at the premium and which are not.